Two colleagues at a travel agency connected the same itinerary connector. Marek sees its app as a tile on Claude's **Artifacts** page and opens it directly, while Lena finds nothing there and has to ask Claude each time.

A quick look at Lena's message box can settle one cause. The tile comes from an MCP App entry point, and a user sees entry points only with the unified Claude experience, in which chat and Cowork are combined. If her message box lets her pick between **Chat** and **Cowork**, her account lacks that experience, and the app stays unlisted with no error. On Team and Enterprise plans, an Owner or Primary Owner controls it through the **Chat and Cowork unified** setting. Until she has it, asking Claude in a conversation opens the app.